At a logistics company, Svetlana hosts the team's plugin catalog on an internal GitLab server. She copies `gitlab.example.com/group/project` from her browser, passes it to `/plugin marketplace add` in Claude Code, and gets `'<source>' is not a valid GitHub owner/repo shorthand` with a list of accepted forms.

The `owner/repo` shorthand for a marketplace, a catalog Claude Code installs plugins from, is GitHub-only and has to follow GitHub's naming rules. A hostname or an extra path segment fails, so `github.com/owner/repo` is refused too. The right form depends on where the marketplace is hosted:

* **A repository on any host**: the full clone URL
* **A hosted `marketplace.json`**: its `https://` URL
* **A local checkout**: `./path` or an absolute path

Svetlana passes her repository's full clone URL, then confirms the add with `/plugin marketplace list`.